**Lab exercise: two files, two listings in one Claude Managed Agents session (Anthropic Java SDK)**

*Goal.* Attach files in both available ways, then compare a session's resource listing with its file listing. Start with an existing agent, an environment, and two uploaded files held in `first` and `second`.

*Part 1. Mount at creation.*

```java
var session = client.beta().sessions().create(SessionCreateParams.builder()
    .agent(agent.id())
    .environmentId(environment.id())
    .asyncTools(BetaManagedAgentsSessionAsyncToolsEnabledParams.builder().build())
    .addResource(BetaManagedAgentsFileResourceParams.builder()
        .fileId(first.id())
        .mountPath("/data.csv")
        .build())
    .build());
```

The session begins with the first file mounted at `/data.csv`.

*Part 2. Attach afterwards.* No new session is required for the second file, and the file ID alone is enough for the inner params.

```java
client.beta().sessions().resources().add(session.id(), ResourceAddParams.builder()
    .betaManagedAgentsFileResourceParams(BetaManagedAgentsFileResourceParams.builder()
        .fileId(second.id())
        .build())
    .build());
```

*Part 3. List resources.* Iterate over `client.beta().sessions().resources().list(session.id()).data()`. Every entry is a discriminated union, meaning it is one of several variants. Call `entry.asFile()` after `entry.isFile()` is true, or `entry.asGitHubRepository()` after `entry.isGitHubRepository()` is true, and print `id()` and `_type()` from whichever variant you hold.

*Part 4. List files.* Build `FileListParams.builder().scopeId(session.id()).addBeta("managed-agents-2026-04-01").build()` and pass it to `client.beta().files().list(...)`. The scope ID confines the listing to this session, and the request carries the named beta.

*Discussion.* Part 3 answers what is attached to the session. Part 4 returns mounted files together with the session's output files, which is why `downloadable()` has to be checked on each entry before a download is attempted.